**Why a Claude API key changes jobs when you self-host Claude Managed Agents**

With the hosted Claude Managed Agents service, which Anthropic runs, an application authenticates its requests with a Claude API key. Self-hosted Claude Managed Agents places a server of your own, `cma-server`, between the application and the model. That creates two separate connections, and each has its own credential.

The first connection runs from your application to your server. The credential here is the server API key, which setup generates. It takes over the role that the Claude API key plays with the hosted service: an application holds it, and it authenticates the application's requests, now addressed to your server.

The second connection runs from your server to the inference provider, the place where the model runs. The server authenticates these model calls with the inference credential, and a Claude API key is one thing that can serve as that credential. A Claude API key can therefore still be part of a self-hosted deployment, held by the server. Applications don't need it in that role, because the server runs the agent loop and calls the provider whenever the agent needs the model.

Unless you configure another provider, the second connection ends at the Claude API. Each call delivers the conversation so far, and a call to the Claude API also includes the ID of the session, the ID of that session's agent and the ID of that session's environment.

| Connection | Credential | Holder |
| --- | --- | --- |
| Application to your server | Server API key | Application |
| Server to inference provider | Inference credential, such as a Claude API key | Server |